An API key tells Claude in Microsoft Foundry who is calling, and a location tells the Anthropic SDK's Foundry client where to call, so key-based authentication requires both. The location can be a resource name like `example-resource` or a full base URL like `https://example-resource.services.ai.azure.com/anthropic/`. For the key, the client checks the environment on its own and uses the value of `ANTHROPIC_FOUNDRY_API_KEY` if that variable has been defined.